**Taking down a page after deleting the conversation**

Omar posted a link to a rental listing he built in Claude. The flat is now let, so he deleted the chat where he made it, yet people still seem to be viewing the listing.

Deleting the chat may not stop sharing a Claude artifact. To stop sharing, Omar uses Claude on the web or Claude Desktop and opens the artifact, then clicks "Shared" (the label the "Share" button carries once an artifact is shared). Next to "Copy link," he opens the menu that shows who can open it and chooses "Only people invited." With nobody invited, it then reads "Only you."

Anyone he added or invited keeps access until he opens their access level and selects "Remove"; with a keyboard, pressing Tab reaches "Remove." To be sure that sharing has ended, he can delete the artifact itself.